**What values do the two `type` fields inside a Claude Managed Agents environment `config` take? I keep mixing them up.**

They answer different questions. In a CreateEnvironment request (Managed Agents beta), `config.type` selects the kind of environment, either `cloud` or `self_hosted`. One level deeper, `config.networking.type` selects the networking mode, either `unrestricted` or `limited`.

```json
{
  "name": "build-env",
  "config": {
    "type": "cloud",
    "networking": { "type": "unrestricted" },
    "packages": { }
  }
}
```

`networking` is a union defined in the SDK types, so check those types for the exact shape of each variant. The third member of `config` is `packages`, an object. Python and TypeScript send this with `client.beta.environments.create`, and Go uses `client.Beta.Environments.New`.